# Exercise: fill in a multi-platform model map for Claude Haiku 5.5

An application that calls the Messages API keeps its own YAML file, with one Claude Haiku 4.5 model ID per deployment. The task is to supply the Claude Haiku 5.5 value for each line.

```yaml
claude_api: claude-haiku-4-5-20251001
claude_platform_on_aws: claude-haiku-4-5
microsoft_foundry: claude-haiku-4-5
google_cloud_anthropic_managed: claude-haiku-4-5-20251001
google_cloud_google_managed: claude-haiku-4-5@20251001
bedrock_mantle: anthropic.claude-haiku-4-5
bedrock_runtime: global.anthropic.claude-haiku-4-5-20251001-v1:0
```

## Solution

```yaml
claude_api: claude-haiku-5-5
claude_platform_on_aws: claude-haiku-5-5
microsoft_foundry: claude-haiku-5-5
google_cloud_anthropic_managed: claude-haiku-5-5
google_cloud_google_managed: claude-haiku-5-5
bedrock_mantle: anthropic.claude-haiku-5-5
bedrock_runtime: global.anthropic.claude-haiku-5-5
```

## Explanation

Five lines collapse to a single string. The Claude API, Claude Platform on AWS, Microsoft Foundry and both forms of Claude Models on Google Cloud (Anthropic managed and Google managed) all call the model `claude-haiku-5-5`. That ID is fixed. It carries no date suffix and has no separate alias, so appending a date to imitate the older pattern would be a mistake. Had the Claude API line read `claude-haiku-4-5`, the other form of the old ID there, the answer would be the same.

Amazon Bedrock is the exception, and its two endpoints differ. The `bedrock-mantle` ID starts with `anthropic.`, while the `bedrock-runtime` ID starts with `global.anthropic.`. On `bedrock-runtime`, a regional prefix may take the place of `global.`, for Claude Haiku 4.5 and Claude Haiku 5.5 alike.

## Extension

Suppose the file also records which computer use tool version each deployment sends, currently `computer_20250124`. For Claude Haiku 5.5, replace it with the `computer_toolset_20260801` toolset. On Amazon Bedrock there is a second valid choice, `computer_20251124`.